When Java code for the Claude API has to refer to a beta flag, the Anthropic Java SDK supplies constants for the purpose. To locate them, stop at `com.anthropic.models.beta` without continuing into its `messages` subpackage, which is where beta request and response types are kept. The class carrying the constants is named `AnthropicBeta`, and this wildcard import brings it into scope:

```java
import com.anthropic.models.beta.*;
```